Thinking still needs space when Claude Haiku 5.5 is tuned for speed. A developer who drops effort (the model's main speed and cost control) to `low` might size the output limit to fit two sentences exactly, but the limit should allow extra room. The Python request below expects a brief summary and permits 1024 tokens:

```python
client = anthropic.Anthropic()

message = client.messages.create(
    model="claude-haiku-5-5",
    max_tokens=1024,
    output_config={"effort": "low"},
    messages=[{"role": "user", "content": "Summarize this customer feedback in 2 sentences: [feedback text]"}],
)
```

That headroom is set in the Messages API's `max_tokens` parameter.